**Q: I have an Admin API key. Can I use it with curl to create a federation rule?**

No, Admin API keys are not accepted by the Claude API's Create Federation Rule endpoint. The bearer token has to be an OAuth access token with the `org:admin` scope, obtained from `ant auth login --scope org:admin` or from a workload identity federation rule. Post a JSON body with three headers, replacing `<token>` with that OAuth token:

```bash
curl https://api.anthropic.com/v1/organizations/federation_rules \
    -H 'Content-Type: application/json' \
    -H 'anthropic-version: 2026-10-21' \
    -H "Authorization: Bearer <token>" \
    -d '{
          "issuer_id": "fdis_01SDCCSbTxrXDpWc1phhtcfK",
          "match": {"subject_prefix": "repo:my-org/my-repo:ref:refs/heads/main"},
          "name": "prod-deploy-pipeline",
          "oauth_scope": "workspace:developer",
          "target": {
            "service_account_id": "svac_01SDCCSbTxrXDpWc1phhtcfK",
            "type": "service_account"
          },
          "workspace_id": "wrkspc_01AbCdEfGhJkLmNpQrStUvWx"
        }'
```

An OAuth token can manage rules whose `oauth_scope` is `workspace:developer` or `workspace:inference`. Other scopes may need a Console session.